A newsroom tool that condenses wire stories has begun charging Claude usage to each publisher's own account. The developer logs the size of every prompt before sending it and worries that this sizing call will either fail on the new payment field or act on it.

With the right header, neither happens. The payment field is `billing_policy`, part of Linked billing, the beta feature of Claude Platform OAuth that lets an app bill Claude API requests to a customer's Claude organization. The token counting endpoint, `/v1/messages/count_tokens`, accepts `billing_policy` and then ignores it. The condition is that the request carries the beta header `user-profiles-billing-2026-10-01`. The developer adds that header to the sizing call, just as on the Messages API call that bills the publisher. Endpoints, parameters and behavior can change while the beta lasts.